Working through a legal contract or research paper, discussing a financial forecast or product roadmap, and keeping up a customer support inquiry or project planning discussion over many steps were the business uses Anthropic cited on May 1, 2024. It grouped them as long documents, complex topics and multi-step conversations, and attributed all three to one feature: the 200K context window that came with the newly launched Claude Team plan.